For every learner who opens a chat, a driving school's theory-practice app constructs a new Claude client, only so the traces can carry that chat's label. Most of the configuration is identical each time.

The Anthropic Java SDK splits OpenTelemetry settings into two levels, so one shared client is enough. Client-wide choices, such as the tracer provider and the content mode, belong in `OpenTelemetryOptions` on the client builder. The conversation ID for a single call belongs in `OpenTelemetryRequestOptions`, nested in `RequestOptions`. Both builders have a method called `openTelemetry(...)`, which makes the two easy to confuse:

```java
var client = AnthropicOkHttpClient.builder()
    .fromEnv()
    .openTelemetry(OpenTelemetryOptions.fromEnv().toBuilder()
        .tracerProvider(tracerProvider)
        .build())
    .build();

var message = client.messages().create(params, RequestOptions.builder()
    .openTelemetry(OpenTelemetryRequestOptions.builder().conversationId("conv_42").build())
    .build());
```

The first block runs once at startup; the second runs per message.